**Desktop update checks on a network that blocks `api.anthropic.com`**

Marcus runs endpoint management at a county public works department. The department's network blocks `api.anthropic.com`, and he wants staff copies of Claude Desktop to look for new versions without asking the network team to lift that block.

Claude for Government has a setting for this kind of network. Release 2026.10.22.1 added **Check for updates on releases.claude.com**, found under Config > Compliance and telemetry. It was made for networks that block `api.anthropic.com`.

Two conditions matter for Marcus. The setting shipped off by default, so an admin has to turn it on. It also needs Claude Desktop 1.26832.0 or later, so he should confirm that the department's computers have reached at least that version before counting on the setting.